For sandbox pods to trust the dispatcher in self-hosted Claude Managed Agents on Kubernetes, one certificate is stored twice in the namespace `cma`. It is an EC P-384 certificate, valid 825 days for `cma-dispatcher.cma.svc` and `cma-dispatcher.cma.svc.cluster.local`, made with `openssl req -x509` under `umask 077`. With its key it becomes the TLS Secret `cma-dispatcher-tls`, and alone it becomes `ca.crt` in the ConfigMap `cma-dispatcher-ca`. The local key file is deleted last:

```bash
kubectl -n cma create secret tls cma-dispatcher-tls --cert=tls.crt --key=tls.key --dry-run=client -o yaml | kubectl apply -f - &&
kubectl -n cma create configmap cma-dispatcher-ca --from-file=ca.crt=tls.crt --dry-run=client -o yaml | kubectl apply -f - && rm -f tls.key
```